A conference-planning service generates speaker decks with Claude and must save each one to disk. The developer also wants the script to skip the save when the response contains no file.

The decks come from the PowerPoint Agent Skill, which saves its output in the code execution container. The Files API downloads it by ID. In the Python SDK, with a Messages API `response` from a current code execution tool version:

```python
import tempfile
from pathlib import Path

file_id = None
for block in response.content:
    if block.type == "bash_code_execution_tool_result":
        if block.content.type == "bash_code_execution_result":
            for output in block.content.content:
                file_id = output.file_id

if file_id:
    output_path = Path(tempfile.gettempdir()) / "speaker_deck.pptx"
    file_content = client.files.download(file_id=file_id)
    file_content.write_to_file(output_path)
```

Starting with `file_id = None` lets `if file_id:` bypass the download when extraction finds nothing. Otherwise `client.files.download` fetches the file and `write_to_file` stores it, here in the system temp directory.